For a tool that tidies screenplay drafts, a developer began designing her own definitions for "read file" and "edit file" so that Claude could work on scripts. She wondered whether something ready-made existed.

The text editor tool on Claude Platform comes with a schema defined by Anthropic. She enables it by adding an entry to the `tools` array of a Messages API request. The entry has two identifying fields: `name`, which is `str_replace_based_edit_tool`, and `type`, a versioned string such as `text_editor_20250728`. In the Python SDK, the argument to `client.messages.create` looks like this:

```python
tools=[
    {
        "type": "text_editor_20250728",
        "name": "str_replace_based_edit_tool",
    }
]
```

With this entry in place, Claude can ask to view and modify the drafts. Her application still performs the reads and edits, since the tool runs in her environment.